The listing for a photo-sorting tool looks bare: a hyphenated identifier, one line of text and nothing else. Its maker, a freelance photographer who codes on weekends, wants a friendly title, a fuller explanation and some images.

His tool ships as an MCPB bundle, a local MCP server packaged with its runtime, and the v0.4 manifest has optional top-level fields for this. `display_name` gives a human-friendly name and falls back to `name` when omitted. `long_description` is Markdown shown on the detail page. `icon` or `icons` point to icon files in the bundle, and `screenshots` is an array of image paths. `keywords` is a string array for search.

Other optional fields include the URLs `homepage`, `repository`, `documentation` and `support`, plus `license` (an SPDX identifier), `localization` (i18n bundles), `privacy_policies` (URLs), `user_config` (install-time settings) and `compatibility` (host, platform and runtime requirements).